A team that wants an AI summary of customer sentiment, competitive interest or in-market buyer research can draw that material from the G2 platform. The Claude marketplace lists a plugin for this purpose, the G2 MCP server, and the claim that it lets AI summarize those three things comes from the plugin's own listing.